**Following one sentence from a webpage to the writer**

A sentence on an untrusted page can travel through a Claude Managed Agents (beta) multiagent session in two hops. The fetcher, which reads pages and search results, includes it in the short results its system prompt asks for. The lead, which reads your message and the agents' replies, may repeat it in the writer's task. The writer's tools therefore stay on `auto` or `always_ask`, as in these Python `configs` entries of its agent toolset:

```python
"configs": [
    {"name": "write", "enabled": True, "permission_policy": {"type": "auto"}},
    {"name": "bash", "enabled": True, "permission_policy": {"type": "always_ask"}},
]
```

This path runs through the design called splitting reading from acting.